An operations assistant at a real estate agency has just installed the Cloudinary plugin for Claude so that agents' property photos can be managed in conversation. She wants to know what is left to do before her first request, and whether one sign-in covers everything, including the automated workflows her manager asked about.

Two separate steps are involved. After installing the plugin, a user authorizes via OAuth to connect their Cloudinary account. The exception is the Mediaflows server, one of the five MCP servers that the plugin connects and the one that handles automated media workflows. It requires manual API key setup.

She completes the OAuth authorization first. Because her manager wants automation, such as the listing's example "Set up a Mediaflow to auto-optimize images on upload", she also sets up the API key for Mediaflows by hand.